**Comparison: Four Companies Using Memory in Claude Managed Agents**

When Anthropic announced built-in memory for Claude Managed Agents, which lets agents learn across sessions, it reported that teams had been using the feature to close feedback loops, speed up verification, and replace custom retrieval infrastructure. It described four companies.

| Company | What memory does | Reported outcome |
|---|---|---|
| Netflix | Agents carry context across sessions, including insights that took multiple turns to uncover and corrections from a human mid-conversation | According to Anthropic, this takes the place of manually updating prompts and skills |
| Rakuten | Task-based long-running agents learn from every session and avoid repeating past mistakes | Rakuten reported 97% fewer first-pass errors at 27% lower cost and 34% lower latency |
| Wisedocs | Agents in a document verification pipeline identify and remember recurring document issues | Wisedocs reported verification sped up by 30% |
| Ando | A workplace messaging platform, which Ando is building on Managed Agents, captures how each organization interacts | Ando said it could stop building memory infrastructure and focus on the product itself |

Some details do not fit in the table. Rakuten's agents do their learning within workspace-scoped, observable boundaries. Wisedocs said its cross-session memory covered issues the team had not thought about. Of the four accounts, only Rakuten's and Wisedocs' include numbers.